Logs from Olu's warranty agent show two opposite problems. On some cases it fetches every attachment for a simple question, and on others it decides without checking the customer's history.

His system prompt, the standing instructions sent to the Claude API, can state which tool calls are mandatory and which are conditional. The Claude Cookbook's Cost Optimization example does so for an auto claims agent with this wording:

```text
Standard investigation on every claim: retrieve the claim record, the policy,
the policyholder's claim history, and the SIU fraud-indicator score before
deciding; pull the estimate, photos, or additional documents only when the
decision turns on them.
```

Four lookups are required on every claim, including the score from SIU, the fraud unit. The estimate, photos and extra documents are reserved for cases where the decision depends on them. Olu can sort his warranty lookups into the same two groups.